Holding their own key and safety data bucket puts a condition on a customer regardless of what kind of Claude product you run. The same condition extends to all of your customers when you keep the key and bucket yourself and your end users can send open-ended prompts for open-ended output, which makes the offering promptable. In both situations the condition is customer eligibility for Enterprise Frontier Safeguards (EFS), which is in beta for customer traffic.